The `database` check in a `not_ready` readiness answer from self-hosted Claude Managed Agents fails for one of two reasons. Either the database turned down the server's login, as happens with a wrong password, or a connection that was already open broke. The server log of the Docker Compose stack tells the two apart:

```bash
docker compose logs -f cma-server
```

When neither appears in the log, verify that the server is able to reach the database.